**`data` and `last_id` on a list page (Anthropic Python SDK)**

`data` and `last_id` are attributes of a page returned by a Claude API list call such as `client.messages.batches.list(limit=20)` in the Anthropic Python SDK. `data` holds the items on that page. `last_id` is the next page cursor, the marker for where the following page starts. Together they let code work directly with the returned page.

```python
from anthropic import Anthropic

client = Anthropic()

first_page = client.messages.batches.list(limit=20)
print(f"next page cursor: {first_page.last_id}")
for batch in first_page.data:
    print(batch.id)
```